Getting one OpenTelemetry span per Claude request from the `anthropic` Python SDK (a beta feature) takes no changes to the client. The package depends only on `opentelemetry-api`, which records nothing by itself, so install `opentelemetry-sdk` and an exporter too. Then build a `TracerProvider`, attach processors with `add_span_processor()`, and make the provider global. That last step has to happen ahead of the first request that should be traced, and the call that does it is `trace.set_tracer_provider()`.

```python
import anthropic
from opentelemetry import trace
from opentelemetry.exporter.otlp.proto.http.trace_exporter import OTLPSpanExporter
from opentelemetry.sdk.resources import Resource
from opentelemetry.sdk.trace import TracerProvider
from opentelemetry.sdk.trace.export import BatchSpanProcessor

provider = TracerProvider(resource=Resource.create({"service.name": "otel-cookbook"}))
provider.add_span_processor(BatchSpanProcessor(OTLPSpanExporter()))
trace.set_tracer_provider(provider)

client = anthropic.Anthropic()  # no tracing arguments
```